Lucia set a policy for which plugin tools her architecture firm's staff may use in Claude Desktop. On her own laptop it works. On a designer's workstation that has not been updated in a while, the plugin tools behave as if no rule existed.

The firm serves Claude Desktop's configuration from a Claude apps gateway, and Lucia's rule is `orgPluginSettings` in a policy's `desktop` block, where Claude Desktop settings are set directly. The gateway serves that setting in array form. Claude Desktop releases before 1.15200.0 ignore the array form and enforce no plugin tool policy at all, which matches what she sees on the workstation. The remedy is on the members' machines: Lucia checks the installed versions and updates Claude Desktop to 1.15200.0 or later everywhere before she relies on `orgPluginSettings`.